**Checking whether a project document still exists**

A developer at a game studio syncs lore notes from a Claude project into the team wiki. One note keeps failing with `No project document found with the provided id.`, and his workaround is to retry it every hour.

Retrying does not answer the question. This Compliance API 404 `not_found_error` means that the text project document ID (`claude_proj_doc_...`) does not exist or has been deleted. To confirm, list what the project currently holds:

```text
GET /v1/compliance/apps/projects/{project_id}/attachments
```

The response shows the project's current attachments. If the document is missing from that list, it was deleted, and he can drop the ID from the sync queue. Should he need only metadata about it, a `claude_project_document_uploaded` activity record in the Activity Feed supplies some.